At list prices, a solved task cost $5.38 USD for Claude Opus 5.5 whether responses were limited to 16,384 or 64,000 tokens, but the larger limit solved 75.6% of tasks against 57.6%. Claude Fable 5.2 solved 77.4% for $24.42 USD each at 64,000, against 20.3% for $27.96 USD at 16,384. These figures come from Anthropic's internal repository-task benchmark, with one attempt per task at default Messages API effort. Read them within one model, because the two were measured in separate runs. The limit being varied was `max_tokens`.